**More questions during planning, and a new MCP response field**

Users of Claude Code began receiving questions from Claude more frequently in plan mode after a release that also gave it an interactive tool for asking questions. That release touched MCP as well: tool responses carrying the field below became supported.

```
structuredContent
```

All three changes belong to Claude Code version 2.0.21.